Rate limit utilization on the Claude API can be improved with the 1-hour prompt cache. The reason lies in how hits are counted: a cache hit, where a request reuses a prompt prefix that is already stored, is not deducted against your rate limit. The 1-hour duration keeps an entry longer than the default 5 minutes, is offered at additional cost, and is turned on with `"ttl": "1h"` in the `cache_control` definition.